**Q: Which skill in the Codacy plugin pulls data from Codacy Cloud, and when should it kick in?**

That is codacy-cloud-cli. This skill, part of the Codacy plugin for Claude Code, uses the Codacy Cloud CLI (a command-line tool) to query six kinds of things on Codacy Cloud: repositories, issues, security findings, pull requests, tools and patterns. Its description says to use it whenever the user mentions Codacy or asks about code quality metrics. A request that names Codacy, or a question about a repository's code quality metrics, therefore fits the stated trigger. Local static analysis belongs to a different skill in the same plugin, codacy-analysis-cli.